**Decision Guide: Does Coinversa Pulse Fit the Job?**

Coinversa Pulse is a Claude marketplace plugin with live crypto, stock, gold and oil trading data from Hyperliquid. The questions below match common needs to what its listing describes.

**Do you want to see what leading traders are doing?** That is the plugin's stated purpose. It shows the activity of the best traders and whales on markets that include Bitcoin, ETH and the S&P 500.

**Do you need the data in your own software?** The listing says that builders can get the same data over a REST API and through live WebSocket streams. It adds builder-DEX revenue and user analytics to that offer (DEX stands for decentralized exchange).

**Do you want builder-related tools inside Claude?** The plugin lists ten with the `builder_` prefix: `builder_cohorts`, `builder_fills`, `builder_journey`, `builder_leaderboard`, `builder_lifecycle`, `builder_orders`, `builder_overlap`, `builder_profile`, `builder_retention` and `builder_traders`. Two asset tools, `list_asset` and `list_assets`, are listed as well.

**Do you want something that executes trades?** Coinversa Pulse does not do that. Its tools, over 100 in total, are read-only, and the listing states that Coinversa never places trades, never touches funds and never asks for wallet keys.

**Do you want investment advice?** The listing rules this out and describes the plugin as market data and analytics only.

**Are you willing to have an account?** One is required. A Coinversa account is free, the sign-in happens when the plugin is connected, and new accounts receive a Pro trial that lasts 14 days.